Copying an API key onto every machine that runs a solar-panel monitoring service has become a chore. The Java developer asks whether a key is the only way to authenticate with the Claude API.

It is not. The authentication options for the Anthropic Java SDK include Workload Identity Federation, which issues access tokens. `fromEnv()` can find a credential from federation, or from a CLI sign-in, so the service doesn't have to set a key through the client options:

```java
AnthropicClient client = AnthropicOkHttpClient.fromEnv();
```

A developer who prefers to pass the credential directly gives an access token, such as one issued by federation, to the builder method `authToken()`. The method `apiKey()` is for a Developer API key. Some credential is always needed, because the API returns a 401 error without one. Where several are present, the SDK's credential precedence decides which wins.